# Upgrade note: headersHelper behavior before and since Claude Code v2.1.238

A `headersHelper` is a shell command that Claude Code runs to generate headers for an MCP server. Two of its behaviors were different before v2.1.238.

## Folder trust

Before v2.1.238, the helpers of project `.mcp.json` and local-scope servers ran unchecked in a `claude -p` or SDK session. An interactive session ran them once a parent folder had been trusted.

From v2.1.238, the project directory that declares the server must itself be trusted. Until then, Claude Code connects the server with nothing but its static `headers`. A `claude -p` or SDK session also writes a `headersHelper not run` line to stderr for each affected server, explaining how to grant the trust. To grant it with no dialog, edit `~/.claude.json` and set `projects["<path>"].hasTrustDialogAccepted` to `true`, using the folder Claude Code keys the trust on as `<path>`.

Servers declared inline in an agent file are handled more strictly. If the file comes from your project's `.claude/agents/` directory or from an `--add-dir` directory, Claude Code doesn't load the server until you trust that project or directory itself. An unloaded server's helper never runs.

## Working directory

Before v2.1.238, Claude Code used the directory you started it in for helpers of user-scope servers, managed MCP servers, claude.ai connectors and agent files from outside your project. These helpers now run in your configuration directory, meaning `~/.claude` or the directory set in `CLAUDE_CONFIG_DIR`. Agent files from an `--add-dir` directory belong to this group. Check such helpers for relative paths that assumed the launch directory.